A weather-alert service talks to Claude in two places: a Python application that writes the alerts and a shell script that sends a nightly check with cURL. Estimating the switch from Google's hosted offering to Anthropic's, the developer gives both the same amount of time.

They differ. When moving from Claude Models on Google Cloud (Google managed) to Claude Models on Google Cloud (Anthropic managed), SDK code changes where the client is imported and created. In Python, `AnthropicGoogleCloud()` takes over from `AnthropicVertex`. The Messages API calls made with that client remain as written, with two exceptions to review: model IDs and the features the code uses.

The shell script has no client object to swap. A cURL request needs three things changed: its URL, its headers, and its body. The estimate should list those three edits separately.